**We run our own workflow engine. Does using Claude for Legal mean moving everyone onto a desktop plugin, or getting a different version if we go through an API?**

Neither is the case. Everything in Claude for Legal (the anthropics/claude-for-legal repository) is available "two ways from one source." One way is to install it as a plugin for Claude Cowork or Claude Code. The other is to deploy it through the Claude Managed Agents API, behind your own workflow engine. Both routes use the same system prompt and the same skills, so the decision you are making is where it runs. A team that already has a workflow engine can take the Managed Agents route, and a team that prefers a plugin can install one in Cowork or Claude Code.